**Q: I'm new to MCP and got dropped into an existing TypeScript server that uses SDK v1. How do I add a tool that a client can call?**

Call `server.registerTool` with three arguments: the tool's name, a config object, and a handler. The Node/TypeScript guide in Anthropic's mcp-builder skill gives this pattern for v1 of `@modelcontextprotocol/sdk`:

```typescript
server.registerTool(
  "tool_name",
  {
    title: "Tool Display Name",
    description: "What the tool does",
    inputSchema: { param: z.string() },
    outputSchema: { result: z.string() }
  },
  async ({ param }) => {
    const output = { result: `Processed: ${param}` };
    return {
      content: [{ type: "text", text: JSON.stringify(output) }],
      structuredContent: output
    };
  }
);
```

The config carries fields such as `title`, `description`, `inputSchema` and `outputSchema`, with the schemas written in Zod (`z` is imported from `zod`). The handler is an async function that receives the input parameters, here `param`, and returns the tool's result.